Two checks remain after Claude writes a brief section with Anthropic's litigation tooling: each citation has to be verified, and a partner has to review each argument. Those checks are required because the output is a draft and not a finished brief. The skill that says so about itself is brief-section-drafter, found in the litigation-legal plugin of the claude-for-legal repository, which describes its purpose as producing the first draft for a partner to edit.